**Where Anthropic's control ends in a self-hosted sandbox**

Claude Managed Agents, a beta feature (beta header `managed-agents-2026-04-01`), lets a team host its own sandbox, the place where an agent's tools execute. A worker process run by the team claims items from the environment's work queue and submits results back to sessions. Anthropic secures what it operates in every environment: session and work queue integrity, multitenant isolation, and agent-context minimization. Four consequences follow from the fact that its security boundary stops at the sandbox.

The first concerns the build. Anthropic doesn't examine the sandbox image or the runtime, and it has no way to verify the worker build. If a dependency in the image is tampered with, that supply-chain compromise is invisible from Anthropic's side.

The second concerns tools that share a sandbox. Keeping one tool execution separated from another inside the boundary is wholly the operator's job. Tools run with whatever permissions the operator's process holds.

The third concerns permission policies. A permission policy decides one thing: whether a call that the model makes to a tool is allowed to run. Code that is already executing on the worker's host doesn't have to go through a model call, so the policy can't keep it away from a custom tool's code or credentials. A `bash` command issued by the agent counts as such code.

The fourth concerns data. Conversation content and tool outputs pass through the worker and remain in the operator's environment. From the moment session content arrives at the worker, Anthropic's data lifecycle controls no longer cover it, and Anthropic can't enforce retention there. Retaining, redacting or deleting that content is up to the operator.